`async_tools` is an optional object on Claude Managed Agents session creation. With the value `{type: "enabled"}`, the agent keeps working and reads messages while its tool calls run. The setting is create-only and is off when omitted, and setting it is recommended for new sessions. Enabling it also changes how the client answers tool calls. In the TypeScript SDK's beta namespace:

```ts
const session = await client.beta.sessions.create({
  agent: agent.id,
  environment_id: environmentId,
  async_tools: { type: "enabled" },
});
```